**`/compact` in Claude Code**

`/compact [instructions]` frees up context in Claude Code by summarizing the conversation so far. Any text after the command serves as focus instructions for the summary, and it is optional. Because the same conversation continues afterward, `/compact` is the command to use in place of `/clear` when you need space but are not starting over.

```
/compact focus on the failing tests
```